**I live in the UK and use Claude Free. I always assumed my data had to stay in the country. Is that right?**

That assumption is mistaken. Anthropic is a global company and may process data in different countries where it or its partners operate. When it transfers data outside the European Economic Area (EEA) or the UK, it ensures protection in two ways. One is adequacy decisions, which cover transfers to countries that the European Commission recognizes as having adequate data protection standards. The other is Standard Contractual Clauses (SCCs), included in legal agreements with Anthropic's partners. This applies to the consumer products, such as Claude Free, Pro and Max, and to Claude Code used from accounts on those plans.